When the Claude API returns a property that has no matching struct field in the Anthropic Go SDK, for instance one belonging to an API feature the SDK has not added, the value is still reachable. The SDK puts such undefined properties in a `map[string]respjson.Field` on the response's `.JSON` metadata struct, and that map is named `ExtraFields`. Given a response `res` and the placeholder key `my_unexpected_field`, this prints the raw JSON:

```go
fmt.Println(res.JSON.ExtraFields["my_unexpected_field"].Raw())
```